**Q: Right now I catch refusals from Claude Opus 5.6 and send the same request to another model by hand. Is there anything built in that does this?**

There is, in beta. Server-side fallback has the Claude API retry a refused request on another model and hand you a single response. Turn it on with the `server-side-fallback-2026-07-01` beta and add the `fallbacks` field, set to `"default"` or to a list of up to three entries that name permitted fallback models:

```json
"fallbacks": "default"
```

Claude Opus 5.6 (`claude-opus-5-6`) is supported, on the Claude API and on Claude Models on Google Cloud (Anthropic managed). Only a refusal from a safety classifier triggers the retry, so rate limit and overload errors still come back to you. Some refusal categories are never retried, and batch and Microsoft Foundry requests can't use the field.